Consider this entry from the `skills` array used to create an agent in Claude Managed Agents (beta):

```json
{"type": "custom", "skill_id": "skill_01AbCdEfGhIjKlMnOpQrStUv", "version": "latest"}
```

The identifier in it comes from an earlier action. The developer uploaded their own package of domain expertise to the workspace, and that creation call handed back the `skill_*` ID. Upload first, then reference the returned ID at agent creation: that sequence is how a custom skill is put to use.